Turn two points at the response from turn one, turn three points at the response from turn two, and so on. In this chain, each Claude Messages API request holds just the messages written since the last response. `system` and `tools` stay out of it, since the server already has the values sent when the conversation was first stored. The link is made by continuing a message thread (beta header `message-threads-2026-08-12`) with this field:

```json
"thread": {"type": "continue", "previous_message_id": "<previous id>"}
```